A museum's audio-guide team uses Claude through its Google Cloud project. A new developer tries the browser sign-in she knows from earlier jobs and finds that it gets her no closer to the team's setup.

For Claude Models on Google Cloud (Anthropic managed), the Anthropic CLI (`ant`) is configured with a project and a workspace ID, and `ant auth login` doesn't apply. She can set two variables:

```sh
export ANTHROPIC_GOOGLE_CLOUD_PROJECT="<project>"
export ANTHROPIC_GOOGLE_CLOUD_WORKSPACE_ID="<workspace-id>"
```

Passing `--google-cloud-project` and `--google-cloud-workspace-id` on the command does the same job.

Other credentials can outrank these settings, because `ant` takes the first match in a fixed order. An API key, an auth token, a profile named by `--profile` or `ANTHROPIC_PROFILE`, and Workload Identity Federation variables all come earlier. `ant auth status` shows which source won.